An acquisition by Wix, a wave of new engineers to absorb, and then a shipping pace beyond what any reasonable hiring plan could support: these are the stages that a Code w/ Claude 2026 session description gives for one company's path from a single engineer to hyper-growth. The company in that account is Base44, whose use of Claude Code during this growth is the subject of the talk.